List Federation Rule Workspaces, the Claude API endpoint that shows where a federation rule is enabled, can be called with curl:

```bash
curl https://api.anthropic.com/v1/organizations/federation_rules/$FEDERATION_RULE_ID/workspaces \
    -H 'anthropic-version: 2026-10-21' \
    -H "Authorization: Bearer $ANTHROPIC_API_KEY"
```

Despite its name, the `$ANTHROPIC_API_KEY` variable must hold an OAuth access token with the `org:admin` scope. Admin API keys are not accepted.